**Cron syntax accepted by `CronCreate`**

`CronCreate`, the Claude Code tool that schedules a new session-scoped task, takes a standard 5-field cron expression:

```text
minute hour day-of-month month day-of-week
```

Every field supports wildcards (`*`), single values (`5`), steps (`*/15`), ranges (`1-5`) and comma-separated lists (`1,15,30`). Extended syntax like `L`, `W` and `?` is not supported, and neither are name aliases such as `MON` or `JAN`.